A container or virtual machine that isolates the shell commands Claude asks to run has to be hosted by the developer who builds the application. Anthropic supplies no such environment when a tool is executed by the developer's own code, even though Anthropic defines the tool. Tools of that kind are known in the Claude API as client-side tools, and the bash tool and the text editor tool both belong to the group.